Every month, a finance partner at a travel company asks for one table showing what each advertising channel cost and what it returned. The coordinator who assembles it worries about counting the same spend twice and about losing track of where each result came from.

Automations.app's Ads Reporting & Optimization plugin in the Claude marketplace includes ads-cross-channel-scorecard, a skill to use when building a cross-channel scorecard is the primary task. Its instruction to Claude is: "Use deduplicated comparable spend plus source-labeled outcomes."

The two halves of that instruction match the coordinator's two worries. Spend that is deduplicated and comparable is counted once and can be set side by side across channels. Outcomes that carry a source label show the finance partner where each reported result originated.